Code review is currently the only thing that stops engineers at a fitness-coaching app from uploading documents or queuing overnight jobs in one particular workspace. That workspace, on Claude Platform on AWS, handles Zero Data Retention (ZDR) data, which must not persist server-side. The live coaching chat still has to run there.

A feature-lockdown IAM policy turns the team's convention into an access rule. Claude Platform on AWS maps every API route to an AWS IAM action, so a Deny on `aws-external-anthropic:CreateBatchInference` and `aws-external-anthropic:CreateFile`, scoped to that workspace's ARN, blocks batch processing and file upload there. Synchronous inference (`CreateInference`, which authorizes `POST /v1/messages`) remains available.

Two limits apply. The Deny grants nothing, so it is attached alongside an Allow policy such as `AnthropicInferenceAccess`. It also blocks creation only; other file and batch actions are not denied unless they are listed too.